**The downgrade that never took effect**

To trim spending, Rafael had arranged for several seats on his agency's Claude subscription to drop to a lower tier. Weeks later the seats are unchanged, and he wonders whether somebody called off the plan.

The Compliance API activity feed has a type for that event. `seat_tier_changes_cancelled` records that scheduled seat tier downgrades were cancelled. `GET /v1/compliance/activities` lists activities for the authenticated tenant, which is the caller's parent organization or, for an organization with no parent, the organization itself. Rafael filters it:

```
GET /v1/compliance/activities?activity_types[]=seat_tier_changes_cancelled
```

A matching activity has an `actor` and may include `id`, `created_at`, `organization_id` and `organization_uuid`. It has no type-specific fields, so it confirms the cancellation without listing the affected seats.